**Three instructions about answer length, all from the operator**

*Okay, puzzle for you. My `system` field asks for short answers, a system message at turn 8 asks for detailed ones, and another at turn 20 asks for one-liners. What governs turn 12, and what governs turn 25?*

Turn 12 gets detailed answers and turn 25 gets one-liners. Two precedence rules in the Claude Messages API decide it. First, a mid-conversation system message (a `role: "system"` entry inside `messages`) takes precedence over a conflicting instruction in the top-level `system` field for the turns that follow it, which is why turn 8's message beats the request for brevity. Second, when system messages conflict with each other, the later one takes precedence, so turn 20's message replaces turn 8's from there on. Turns 1 through 7 had only the top-level field.